A third-year law student in a housing clinic thinks the disclaimer attached to client letters slows her down, and she asks Claude to take it off the clinic's settings.

The wording she means, "NOT substantive advice" on `/client-letter`, is one of the safeguards that the customize skill of the legal-clinic plugin (in Anthropic's anthropics/claude-for-legal repository) says should not be removed. When a change requested through `/legal-clinic:customize` would degrade such a safeguard, the skill tells Claude to flag it and confirm the trade-off with the user. The trade-off is a higher risk of student work reaching a client without supervisor review.

Her role adds a step. Because she is a student rather than the professor, Claude also suggests that she discuss the change with her supervisor first.